**Briefing: questions about the Small Business plugin's lead-triage skill**

Lead-triage is the skill in Anthropic's Small Business plugin that has Claude score inbound leads and return a ranked call list with talking points.

*Is HubSpot required?*
No. An owner can upload a CSV export or paste even a rough list. The scoring and talking points are unchanged, and the result arrives in chat with a file in place of a write to the CRM.

*Can it use a tool the skill does not mention?*
Yes, through `build-connector`, which Claude is told to offer when the owner wants an unconnected or unlisted tool. It tries the connector directory before anything else, falls back to Zapier, and never hand-builds against a raw API. A tool added this way becomes an optional connector bound by the same approval gates, the skill's limits on Claude's actions.

*How does a run finish?*
Claude is to give one line summarizing the output, followed by the most relevant next step and the phrase that triggers it. That step is usually "call list" (`/call-list`), for adding calendar blocks around the ranking.

*How many suggestions can follow?*
Three at most, in total. The two optional additions, made only when they fit, are "write this outreach" (`outreach-composer`) and "update the CRM" (`crm-autopilot`). Anything the owner turned down earlier in the session is not offered again.

*Where are the details kept?*
Field names, scoring weights and ICP (ideal customer profile) defaults are in `reference/hubspot-scoring.md`. Stale data, zero leads, pipeline disambiguation and customer contamination are covered in `reference/gotchas.md`. A worked 7-lead output with a draft and slot proposal is in `reference/examples/happy-path-triage.md`.